`location` is an optional setting of the `AnthropicGoogleCloud` client in `@anthropic-ai/google-cloud-sdk`, the TypeScript SDK for Claude Models on Google Cloud (Anthropic managed). It names the GCP location and is one of the values, along with `project` and `workspaceId`, from which the base URL is derived. Its environment variable is `ANTHROPIC_GOOGLE_CLOUD_LOCATION`, and its default is `global`.

```ts
const client = new AnthropicGoogleCloud({
  project: 'my-gcp-project',
  location: 'global',
  workspaceId: 'wrkspc_...',
});
```